**Stream event types and their order**

A Claude response stream, the sequence of events sent when streaming is enabled on an API request, uses six event types that arrive in this order:

1. MessageStart
2. ContentBlockStart
3. ContentBlockDelta
4. ContentBlockStop
5. MessageDelta
6. MessageStop

ContentBlockDelta is the type that repeats, because the generated text is spread across several of these events. The other types frame that text by marking where the message and its content block begin and end.